The organization for end-customer traffic is where Claude Platform user profiles, one record per end customer, get created. Your own usage goes without a user profile. Whether that usage should have an organization of its own is something to ask your Anthropic account team, or Anthropic support when you have no account team. Cloud platforms are a special case: the platform determines which organization holds your user profiles and how you send their IDs, so find that out before you create the first one.